**What `"auto_install"` and `"required"` mean for control over devices**

`"auto_install"` and `"required"` are values of `installationPreference` on a plugin marketplace entry in Claude Desktop on 3P. Under either value, the marketplace's plugins arrive on every device without asking the user, and their hooks and programs run there. If the entry has no pin, anyone who can change the marketplace, or who runs its server, determines what runs on all those devices. A pin (a full commit SHA in `ref` for git, or `manifestSha256` for a `url` marketplace) lets you approve each version first.